Which location should go in the config? A developer building a tide-table app for surfers has to answer that, and she also can't remember where the identifier from setup was shown.

Claude Platform on AWS, operated by Anthropic and accessed through an AWS account, supports all AWS commercial regions. Each workspace, however, is bound to a single AWS region, so the value she sets in `AWS_REGION` is the region of her workspace, for example `us-west-2`. Workspaces are created from the AWS Console after account setup is complete. The workspace ID starts with `wrkspc_` and can be found in two places: under **Workspaces** in the Claude Console, or in the **Workspaces** section of the AWS Console service page. She sets it as `ANTHROPIC_AWS_WORKSPACE_ID`, and the SDK client reads it automatically.